**Q: We limit tickets per buyer, and that worked fine with a web form. What changes once an agent is doing the buying?**

An agent will retry, rephrase, and parallelize in ways a human clicking a button never did, according to Anthropic's commerce agents guide of September 2, 2026. Its general rule is to "enforce every limit on the resulting state rather than the request, and serialize writes per session." For a purchase cap, the check runs on the cart line as it would be after the write, so a second "add two more" can't stack past the limit. Cart writes for one session are also serialized, running one after another, so parallel tool calls in a single turn can't combine to exceed the cap.